A tooling developer wrote a Stop hook for Claude Code that reads the `background_tasks` list and tallies entries by kind. After an update, her count of `shell` entries drops and a value she hadn't handled, `monitor`, turns up.

The new value comes from Claude Code 2.1.329. That release changed Stop and SubagentStop hooks to list a Monitor's script as `monitor` in `background_tasks`. Before the change, the same script was listed as `shell`.

Her tally was matching `shell` and picking up Monitor scripts along the way. To keep counting them on 2.1.329, the hook has to look for `monitor` as well. A SubagentStop hook that reads `background_tasks` sees the same new label.